**A conversation about `summary.json`**

Two engineers are preparing the second variant of a Claude app eval for the claude-api skill's report builder. A variant is one version of the app, kept in its own directory.

**Noor:** My `v2` directory has results, traces, `change.md`, `change.patch` and the snapshots. Is `summary.json` still outstanding?

**Felix:** Only if you want it. The contract has three tiers. `results.jsonl` and `traces/<id>_rep<k>.json` belong in every variant. `change.md`, `change.patch` and the before/after pairs belong in non-baseline variants only. `summary.json` is the optional one.

**Noor:** What does the report do when I skip it?

**Felix:** It falls back to the first line of that variant's `change.md`.

**Noor:** Then that line should read well on its own. I had planned to rename the folder `v2-new-search-tool` so that people could tell what it was.

**Felix:** Leave the folder as `v2`. The builder silently ignores names that don't match `baseline` or `v<N>`. Put the descriptive name at the top of `change.md`, because the first non-heading line there becomes the variant's one-line description.

**Noor:** Suppose I write the summary anyway. What goes in it?

**Felix:** It has four keys: `description`, `label`, `target` and `suspicious`. The `target` key accepts exactly four values: `"system_prompt"`, `"skill"`, `"tools"` or `"code"`.

**Noor:** I edited a tool definition, so my entry would be this:

```json
"target": "tools"
```

**Felix:** Yes, plural. Neither `"tool"` nor `"prompt"` is on the list.